The JID formats guide in the team-chat skill of the partner-built Zoom plugin for Claude warns against parsing JIDs, which identify users and bots in Zoom Team Chat. Its tip reads: "Don’t parse structure unless Zoom explicitly documents the format you need." The warning carries one exception. Reading a JID's internal structure is acceptable under the guide only when Zoom itself has explicitly documented the specific format that the integration requires.